Suppose a designer is about to propose an inline filter for a search results page. First, they can have Claude in Claude Cowork locate all surfaces that use chips, segmented controls, dropdown filters or faceted sidebars. For every match, the request calls for a screenshot or Figma link, the owning team, and performance as engagement or conversion where that data exists. It closes by asking which pattern to reuse, with reasons. A prompt with these parts is a pattern consistency audit prompt.